The EDR sensor integration for Claude Cowork, which runs an endpoint detection and response (EDR) sensor in the Cowork virtual machine on a user's computer, carries no extra charge from Anthropic during the beta. The beta is open to Team and Enterprise plans on Claude Desktop. The sensor itself may still cost money, since the EDR vendor may charge for it, and admins should contact the vendor for pricing details.